# Comparison: settings that resist change on an `anthropic_workspace`

Four arguments of the `anthropic_workspace` resource in the Anthropic Terraform provider (public beta) block an operation, and they do so in different ways.

| Argument | Purpose | What is blocked | What remains possible |
|---|---|---|---|
| `data_residency.workspace_geo` | Region for workspace data storage; "us" is the default and only value | A plan that changes it fails | Setting it when the resource is created |
| `external_key_id` | Customer-managed encryption key (CMEK) configuration | Detaching or replacing the key; a plan that changes it fails | Rotating the underlying key on the cloud KMS, with the ID unchanged |
| `user_profile_id` | User profile that every inference request must name | Replacing or removing it; a plan that changes it fails | Deleting the profile once every Workspace that has it is archived |
| `deletion_protection` | Guard against destroy or replace; default `true` | Destroying or replacing the workspace, which archives it | Setting `false`, applying that change, then proceeding |

Only the last row can be switched off. The first three describe values that stay with the workspace.

`external_key_id` and `user_profile_id` share a remedy: to use a different value, create a new workspace as another `anthropic_workspace` resource and move over to it. They also share a timing detail. A value that is unknown until apply, for instance the `id` of a resource created in the same plan, gets through the plan. Should it prove different, the apply fails and leaves the workspace as it is. The two arguments are linked as well, because a workspace and its key must have the same user profile or both have none.

At request time, the API rejects an inference request through the Workspace that names no profile or a different one.